**`system`, `tools` and fixed fields on a message thread**

`system` and `tools` are set by the create request of a message thread, a Claude API beta (`message-threads-2026-08-12`) that keeps a conversation on the server. After the thread has a response, the SDK helper refuses any turn that alters either one. The API also rejects a change to a fixed field, meaning a field whose value must match the one stored with the thread. Two routes allow a change. Start a new thread from the helper's params (`thread.params` in Python), or call `thread.fork()` and update the fork before its first turn.